A developer of a sports-recap generator had fixed where its model requests are served. Later she sent a small update to raise how much effort the model applies, and afterwards noticed that the location setting had vanished from the agent.

Claude Managed Agents stores that setting as `inference_geo`, a pin of `"us"` or `"global"` nested inside the agent's `model` object. On an update (`POST /v1/agents/{id}`), every `model` field other than `effort` is replaced along with the object. Supplying `model` without `inference_geo` therefore clears the pin, and each model request then follows the workspace's default inference geo.

To keep the pin, she repeats it whenever she sends `model`:

```json
{
  "model": {"id": "claude-opus-5-6", "effort": "high", "inference_geo": "us"}
}
```

An update that omits `model` altogether preserves the stored object, pin included.